Who manages the offering, Google or Anthropic, settles which class a Ruby application needs for Claude on Google Cloud. The gem list does not help tell them apart, because `googleauth` is required in both cases. If the deployment is Claude Models on Google Cloud (Anthropic managed), the Anthropic Ruby SDK's class is `Anthropic::GoogleCloudClient`, a client in beta. If it is Claude Models on Google Cloud (Google managed), the class is `Anthropic::VertexClient`.